**Installing and locating tests in commerce-agents**

Getting all seven packages of anthropics/commerce-agents installed with pinned dependencies is the job of `requirements.txt`, which the script `scripts/install.sh` runs. Anyone who also needs pytest and ruff gets them from `requirements-dev.txt`. A test suite that crosses package boundaries, exercising the shopping and merchant roles on the Messages API, the Claude Agent SDK and Managed Agents, belongs in the root `tests/` directory. Every individual package has a separate `tests/` directory as well.